A drift table, a draft plan, a before-and-after comparison and a rationale memo should carry none of a connected platform's fund health flags or the fund ideas that come with them. The rule behind this exclusion says of such content: "It never goes where a figure is measured against a reference, or into a proposed change." That instruction to Claude appears in `partials/rules/fund-health.md`, part of Anthropic's Claude for Financial Advisors plugin.